Four IAM permissions have to be in place on the target bucket/prefix before Claude Agent SDK for Python transcripts are stored in S3 through the example adapter. They cover putting objects, getting objects, listing the bucket and deleting objects, and their exact names are `s3:PutObject`, `s3:GetObject`, `s3:ListBucket` and `s3:DeleteObject`. This requirement belongs to `S3SessionStore`, the unpackaged reference implementation of the `SessionStore` protocol found in `s3_session_store.py`.